On Nadia's infrastructure team, handoff notes depend on who wrote them. One engineer produces a careful table, another three vague lines, and someone worn out by a rough week writes nothing. As team lead, she wants the same quality from everybody.

Nadia has already customized the `/standup` skill, which comes from the Engineering plugin for Claude Cowork, so it now carries her team's channel list, status labels and handoff template. Cowork lets her share that customized skill with her teammates. Once it is shared, every engineer in the on-call rotation produces the same brief, and nobody starts a shift blind because the last person was too tired to write it up.